Under automatic caching, which a top-level `cache_control` field enables in the Claude Messages API, every request in a conversation caches all content through its last cacheable block. The sequence looks like this, where numbers identify turns:

- A first request ending at User(2) writes everything to the cache.
- The next, ending at User(3), reads System through User(2) and writes Asst(2) and User(3).
- The third, ending at User(4), reads System through User(3) and writes Asst(3) and User(4).

The developer edits no markers between these calls.